**Match the retry to the request that earned the credit**

Suppose a client adds `resumption` to a retry whose original request ran without Resumable Messages (beta, Claude Platform). If that retry holds a fallback credit token and no resumption token, it gets a 400. Fallback credit tokens always originate in requests that didn't use the feature, so their retries leave `resumption` out as well. The error code seen in this situation is `resumption_token_required`.